"Whose rules cover our prompts, Microsoft's or Anthropic's?" The question lands on a developer building a quiz generator for an online course platform, who assumed that calling Claude through Microsoft Foundry meant dealing with one vendor's terms only.

Both companies' terms are in play. Anthropic's data use terms apply to calls to Claude through Microsoft Foundry, and Microsoft's terms also apply to the use of Foundry. This holds under both hosting options, Hosted on Azure and Hosted on Anthropic.

Anthropic's data use terms are the Commercial Terms of Service (anthropic.com/legal/commercial-terms) and the Data Processing Addendum (anthropic.com/legal/data-processing-addendum). One exception matters: if the course platform negotiated an agreement with Anthropic that covers Foundry, the developer should read that agreement instead of those two standard documents.